The repository upgrade guide and the claude-api skill's `{lang}/claude-api/sdk-upgrade.md` are the two forms of guidance for upgrading an Anthropic SDK package across a major version. The guide in the SDK's GitHub repository is the authoritative change list; for Python going from 0.x to 1.x it is `MIGRATION.md` in `anthropic-sdk-python`. The file bundled with the skill, where `{lang}` is a placeholder for the SDK language, is the executable form of that guidance. If the two differ on any point, the repository guide wins.